Sending a document to a public channel, a company-wide list, a vendor, a counterparty or opposing counsel waives its privilege protection, and so does sending work product to a client, according to Anthropic's claude-for-legal privacy-legal plugin. For that reason, whenever a user names a recipient or channel, the plugin's `pia-generation` skill, which drafts Privacy Impact Assessments, first asks if that destination falls within the privilege circle. The skill calls this step its destination check.